Owen, a product manager, asks Claude Tag in Slack about a competitor's pricing and gets an answer with a cited link. He follows up with "open that link and summarize the whole page," and Claude reports that it can't open it. Owen assumes something broke.

Nothing did. In Claude Tag, opening a page isn't part of web search. A search returns content from the pages it matches, which Claude reads and cites. Fetching a URL from the channel's sandbox is a network request, and the host has to be allowed. Claude can therefore answer from a page that search surfaced and still be unable to open the same link.

If Owen's work needs full pages, an admin allows the hosts that serve them. In an Anthropic-hosted environment, that means giving the channel an environment, its sandboxed compute configuration, whose network access setting allows those hosts.